Putting teams on a Zoom Contact Center queue takes `contact_center:write:queue_team:admin`, and taking one team or several off it takes `contact_center:delete:queue_team:admin`, according to the granular OAuth scopes reference in the Zoom plugin for Claude. Individual agents are handled through other scopes. Seeing a queue's agents requires `contact_center:read:list_queue_agents:admin`; assigning, updating and unassigning them require, in that order:

```
contact_center:write:queue_agent:admin
contact_center:update:queue_agent:admin
contact_center:delete:queue_agent:admin
```